**Is IP allowlisting set up in the same place for Claude API organizations and Claude Enterprise? We have one of each.**

No, each kind of organization has its own settings page. IP allowlisting, a beta feature that limits covered requests to IP ranges you trust, is enabled with a toggle named **IP allowlist** in both cases:

- **Claude Platform organization:** the Security page in the Claude Console, at platform.claude.com/settings/security.
- **Claude Enterprise organization:** the **Organization and access** page under **Organization settings** in claude.ai.

Switching the toggle on has no effect by itself. Nothing changes until you save, so you can turn it on, add your ranges, and only then click **Save**. The Enterprise organization keeps its own list, so configure it there as well.